**Q: I'm designing the error handling for our plugin release job. Is there anything I should capture before the upload starts?**

Record the plugin's `latest_version_id` first. In the Claude Enterprise Plugins API, an error from `POST /v1/organizations/plugins/{plugin_id}/versions` does not always mean that nothing was saved. With `503 registration_pending`, the version was stored. With any other `5xx`, the version might have been stored, and the status alone doesn't tell you. You need the earlier `latest_version_id` to find out whether the failed upload was stored.

With the Anthropic Python SDK:

```python
client = anthropic.Anthropic()

plugin = client.organization.plugins.retrieve("plugin_01Hq3vX8kZcN2mB7pR4tY9wL")
latest_before_upload = plugin.latest_version_id
```

Reading the plugin requires the `read:plugins` scope, and the upload requires `write:plugins`.